An observatory summarizes each night's observing log with Claude, from an on-premise Kubernetes cluster whose issuer URL cannot be reached from the internet. One evening the token exchange begins failing, and the engineer on call wants to know which cluster-side cause to suspect first.

With Workload Identity Federation (WIF), Anthropic validates the signature on the pod's service account token against the cluster's JWKS, its published key set. A JWKS key mismatch is the most common Kubernetes-side cause of a failed exchange. The observatory's federation issuer uses `inline` mode, meaning the keys were pasted in, so keeping them current after the signing key rotates is the team's job. The engineer fetches the keys again from inside the cluster:

```bash
kubectl get --raw /openid/v1/jwks
```

The issuer is then updated with the contents of the returned `keys` array, leaving out the surrounding `{"keys": [...]}` wrapper.